**We set up token refresh on an MCP OAuth credential in a vault (Claude API, Managed Agents beta). I assumed the response mirrors the whole refresh config I sent, refresh token included. Does it?**

It mirrors most of the configuration, but the refresh token is not among the returned fields. When an `mcp_oauth` vault credential supports token refresh, its `auth.refresh` object contains:

- `client_id`: the OAuth client ID used when refreshing the access token.
- `token_endpoint`: the URL used to refresh the access token.
- `token_endpoint_auth`: how the client authenticates to that endpoint.
- `resource`: the OAuth resource indicator, optional.
- `scope`: the OAuth scope for the refresh request, optional.

The `refresh` object is itself optional and nullable, so check for it first. It lets you confirm the client and endpoint settings, while the `refresh_token` you supplied at creation stays hidden.